The `@deprecated` schema annotation for `includeContext`, a parameter of the Model Context Protocol's `sampling/createMessage`, is attached to the property as a whole under SEP-2596 (created 2026-04-17). Only the values `"thisServer"` and `"allServers"` are deprecated, but per-value tags cannot be expressed on a string-literal union. MCP's HTTP+SSE transport, the other feature grandfathered as Deprecated, has no types in `schema.ts`, so its deprecation is noted only in the transport prose.